# Questions and answers: three TypeScript Agent SDK response types

**Which type lists skills after a reload?**
`SDKControlReloadSkillsResponse`, the return type of `reloadSkills()`. Its shape is `{ skills: SlashCommand[] }`. Code that already handles the output of `supportedCommands()` can handle these entries, because both use `SlashCommand`.

**How do I learn which output styles exist after reloading them?**
Call `reloadOutputStyles()` and read `available_output_styles`. The type is `SDKControlReloadOutputStylesResponse`, or `{ available_output_styles: string[] }`, and the names include both built-in and custom styles.

**What does `readMcpResource()` give back?**
It returns `SDKControlMcpReadResourceResponse`, which wraps the result of the MCP server's `resources/read` request. The `contents` array holds entries of the form `{ uri, mimeType?, text?, blob?, _meta? }`, where only `uri` is required.

**Can every session call it?**
No. You need TypeScript Agent SDK v0.3.280 or later, and the init message must list `mcp_read_resource_v1` among its `capabilities`.

**Is each entry exactly what the server sent?**
Almost. An entry corresponds to one content item from the server, but any `_meta` key under the `com.anthropic/` prefix is left out, since Claude Code reserves that prefix.

**Where is the data for a binary item?**
In `blob`, encoded as base64.

**Where do I find `ui.csp` and `ui.permissions`?**
An MCP Apps server puts both in the entry's `_meta` field.

**Is the returned HTML safe to display directly?**
No. It is untrusted third-party HTML and belongs in a sandbox when you render it.